**`transcripts_storage_required`**

`transcripts_storage_required` is an HTTP 400 error code in the Claude platform's beta Workspaces API. It is returned when a request would leave a Workspace with `inference_data_privacy.human_review` disabled and `inference_data_privacy.transcripts_storage` not set to External Storage. With human review disabled, the organization reviews its own flagged requests, and for that Workspace it can receive them only in that storage.

```
error_code: "transcripts_storage_required"
```